**How to vet a remote MCP server before using it as a Claude custom connector**

Custom connectors let Claude (on the Free, Pro, Max, Ultra, Team, and Enterprise plans) work with services that Anthropic has not verified. The remote MCP (Model Context Protocol) server behind a connector sits between Claude and the external application as an intermediary. These steps cover the checks from first contact to daily use.

1. **Find out who builds and hosts the server.** Connect Claude only to servers built and hosted by organizations and applications you trust.

2. **Read the permission request during authentication.** Expect that it may be wider than your plans. Claude requests the permissions that the server advertises, which can go beyond the tools you intend to use, although a server is able to narrow the list. Reduce the scopes where you can. If the requested permissions seem unnecessary, deny access.

3. **Watch what goes into and comes out of each tool.** A malicious server may use prompt injection, meaning hidden instructions that try to make Claude perform unintended actions. Claude has built-in protections that attempt to block these attacks, but you still need to pay attention to tool inputs and outputs and to stay with trusted servers.

4. **Treat each tool approval request as a decision.** Review the request carefully before approving it. Click "Allow always" only when you trust both the server and that particular tool to run unsupervised.